**Pathmode and the Intent Layer**

Pathmode is a plugin listed in the Claude marketplace. Its purpose is to connect AI agents to a product team's Intent Layer, which is the term that Pathmode's listing uses for what the agents are linked to. The listing's short summary names three things that come from this connection: strategic context, dependency graphs and implementation prompts.

The component that makes the connection is the Pathmode MCP Server. It is not described as specific to one agent. The listing names Claude Code and Cursor and adds that other AI agents can be connected as well. The aim, in the listing's own words, is that agents "build the right thing, not just any thing."

The longer description breaks down what a connected agent receives into three kinds of material:

1. **Structured specifications.** These cover four elements: objectives, outcomes, constraints and edge cases.
2. **Dependency graph analysis.** This covers three elements: the critical path, bottlenecks and cycles.
3. **Workspace strategy context.** The listing names this third kind without breaking it into parts.

The short summary and the longer description overlap but are not identical. Both mention strategy context and dependency graphs. Implementation prompts appear only in the summary, while the four-part structured specifications appear only in the longer description of the Pathmode MCP Server.